A jewellery seller has a portrait of her brand ambassador and a separate photo of a boxed necklace, and she wants one vertical image of the ambassador holding the box. With the QuickDesign CLI, which Claude uses through the QuickDesign skill in the claude-plugins-community repository, this is an image edit on Nano Banana 2.

```bash
quickdesign image generate \
  --model nano-banana-2 \
  --reference-image ~/path/to/avatar.jpg \
  --reference-image ~/path/to/product.jpg \
  --aspect-ratio 9:16 --resolution 2K \
  -p "@Image1 holds a product matching @Image2 exactly. ..." \
  -o ~/output.png --wait
```

Each photo gets its own `--reference-image` flag, and the `-p` prompt points to them with the labels `@Image1` and `@Image2`: here the portrait and the product. The `--aspect-ratio 9:16 --resolution 2K` options set a vertical 2K result, and `-o ~/output.png --wait` names the file to save. The same command shape serves angle changes and state changes.